Legal compulsion is one of the five standard carveouts that the triage-nda skill, in Anthropic's Legal plugin (anthropics/knowledge-work-plugins on GitHub), expects to find in a non-disclosure agreement. The skill defines it as the right to disclose confidential information when law, regulation or legal process requires it. The right comes with a condition: notice goes to the disclosing party where giving notice is legally permitted.